# Postmortem: the deleted vault that didn't stop an agent

**Context.** The team runs self-hosted Claude Managed Agents with workload authorization grants (beta). The server signs a short-lived JWT that identifies an agent and trades it at an authorization server for an OAuth access token. A `wag` credential in a vault turns this on for one MCP server.

**What happened.** An inventory agent began writing bad records, and the on-call engineer deleted its vault. Calls to the MCP server continued.

**Why.** Deleting or archiving a `wag` credential or its vault leaves running sessions calling the MCP server with another credential or with none. Both objects should have stayed in place.

**What else would have fallen short.** Revoking tokens alone gives no immediate cutoff. An issued token can work until it expires, even after revocation. The servers also reuse a session's token until it nears expiry, for an hour at most, and until then that session can miss changes at the authorization server.

**What should have been done, in order.**

1. Remove the MCP server's entries and toolsets from the agent and from each subagent that any version of the agent lists, old versions included. New calls under the grant fail from this point, although a call already in progress can finish.
2. Ask the authorization server to refuse the agent and those subagents, and to revoke their tokens.
3. Restart every server. While even one has not restarted, putting the entry back makes a held token usable again.
4. Revoke any other vault credential for that MCP server at the place where it was issued.

**Action item.** The on-call guide now lists these four steps under a first line that reads "Do not delete or archive the `wag` credential or its vault."